**`repository_dispatch` in Claude Tag**

`repository_dispatch` is a GitHub event that Claude Tag can't send. In a channel, Claude works as the Claude GitHub App, whose GitHub Actions permissions are fixed and exclude this operation. A request for it is refused with a `403` and this message:

```text
repository_dispatch is not permitted for this session type.
```

The limit is distinct from `workflow_dispatch`: in a repository granted **Read and write**, Claude can dispatch a `workflow_dispatch` workflow.